The office manager of a veterinary clinic hopes to have appointment reminders sent automatically from the clinic's Zoom inbox. A contractor asks him one question before writing any code: which plan is the clinic paying for?

The answer decides whether the project can start. According to the Zoom Mail reference in the partner-built Zoom plugin for Claude (in the anthropics/knowledge-work-plugins repository), integrating with Zoom Mail requires a Zoom Workplace Pro or higher account, written there as "Pro+", that has Zoom Mail. The reference's prerequisites name Zoom Workplace Pro, Standard Pro, Business, or Enterprise accounts. It also says Zoom Mail must be enabled: Pro accounts have it by default, while Business and Enterprise accounts must enable it. If the clinic is on Business, the manager needs to turn Zoom Mail on, and the contractor also needs an OAuth app with mail scopes.